**Does MCP guarantee I'll get every event, in order, if my agent goes offline for a while?**

Not universally. The MCP Events extension (SEP-3415, created 2026-10-05, status Final) supports reliable, ordered delivery but does not require it. A cursor, which is an opaque position marker the server hands your client, makes at-least-once delivery with replay achievable when the upstream system is durable. Many upstreams only push and keep no history, and a mandate would force servers built on them to fake reliability. Such a server may return `cursor: null` to opt out, so check whether you actually received a cursor before you count on replay. The SEP records the design as accepted; the current MCP specification is authoritative for requirements.